Visitors to a museum use an audio-guide chatbot on Claude Sonnet 5.6. A bug somewhere alters earlier messages now and then, and those requests fail. The developer wrote a retry loop that strips out all reasoning by hand, and would rather choose the outcome explicitly.

The setting for that is `prefix_mismatch_behavior`. On models with preserved thinking, a returned thinking block must pass a prefix check, which it fails when `system`, `tools` or any earlier message has changed. `prefix_mismatch_behavior` selects what follows a failure: either the request gets a 400 error, or the API drops the failing thinking blocks.

Dropping thinking has a cost, so it isn't a free repair. The response's `input_transformations` field lists blocks that the API dropped or let through, which helps in finding the bug. The lasting fix is code that only adds to the conversation.